An indemnification clause that needs to become mutual, with the firm's standard fallback language added, can be rewritten without leaving Microsoft Word. You ask Claude, "Make the indemnification mutual and insert our standard fallback language." Requests of this kind belong to the legal contract review use case of Claude for Word, the add-in that Anthropic offers to Pro, Max, Team, and Enterprise plans. Anthropic does not recommend sending the result to a counterparty until a person has reviewed it.